A chat bot for a food-truck network announces when the menu-pricing agent is halted. Its developer wants two messages, "stopping" and "stopped", each naming who did it.

A self-hosted Claude Managed Agents server supplies those details in the agent's `status` object. The response to the pause request has `status.type` set to `pausing`:

```json
"status": {
  "type": "pausing",
  "paused_reason": {
    "type": "manual",
    "paused_by": { "type": "api_actor", "api_key_id": "server" },
    "paused_at": "2026-11-30T19:47:31.371070Z"
  }
}
```

The bot retrieves the agent again until `status.type` becomes `paused`, which usually happens within 30 seconds. Inside `paused_reason`, `type` gives the kind of reason (`manual`), `paused_by` identifies who paused the agent, and `paused_at` holds the time. The "stopped" message should stay modest, since `paused` covers only what the server recorded and a sandbox can outlast it.